**What can our admin change about web fetch without touching code?**

*Several teams share our Claude organization, and I'm a developer, not the admin. Which settings above my request could affect web fetch?*

An organization admin has two controls, both on the Capabilities page of the Claude Console at https://platform.claude.com/settings/capabilities. One turns web fetch off for the whole organization. In that state, any Messages API request that includes the tool fails with a 400 `invalid_request_error` stating that web fetch is not enabled. The other is available while web fetch is on: the admin can set allowed or blocked domains for the tool on that same page. If you hit that 400 error, ask your admin about the setting, or remove web fetch from the request's `tools`.